**How both proxy and upstream certificates verify inside srt**

A process sandboxed by Anthropic Sandbox Runtime (srt) may meet two kinds of certificate: ones minted by srt's proxy and real ones from upstream servers. Both verify because srt hands the process a single trust bundle made of the host's regular roots plus the proxy's MITM CA. Users can supply that CA with `caCertPath`/`caKeyPath`; without them srt uses an ephemeral CA. This arrangement applies when the experimental `network.tlsTerminate` setting is on.